**Am I right that the sign-up link for a Zoom meeting with registration comes back in the create response, so there's no second request to make?**

Yes, that is how the Zoom plugin's meeting lifecycle example handles it (the plugin is `partner-built/zoom-plugin` in Anthropic's knowledge-work-plugins repository). After the meeting is created, the example reads the link from the `registration_url` field of the create-meeting response. Its `createMeeting` helper posts the meeting object to `https://api.zoom.us/v2/users/me/meetings` and returns the parsed JSON, so the field is available as `meeting.registration_url`:

```javascript
const meetingWithRegistration = {
  topic: 'Product Demo',
  type: 2,
  start_time: '2025-03-15T14:00:00Z',
  duration: 60,
  settings: {
    approval_type: 0,  // Automatic approval
    registration_type: 1,  // Attendees register once
    meeting_authentication: false
  }
};

const meeting = await createMeeting(accessToken, meetingWithRegistration);
console.log('Registration URL:', meeting.registration_url);
```